**Retrospective: the one-click Claude deployment we had to redo in Microsoft Foundry**

*What happened.* Marek deployed a Claude model that Microsoft Foundry offers in both hosting options, Hosted on Azure and Hosted on Anthropic. The team wanted Hosted on Anthropic. He found a single catalog entry for the model, selected **Deploy** > **Default settings**, and got a deployment hosted on Azure.

*Why.* The catalog shows one entry per model, however many hosting options the model supports, so the entry itself does not settle the hosting. For a model available in both options, **Default settings** configures Hosted on Azure automatically.

*What we did.* We deployed the model again through **Deploy** > **Custom settings**, which opens a pane with three settings:

- **Model version** decides the hosting. We expanded **Model version settings**, opened the dropdown, and took the version labeled with the option we wanted.
- **Region scope** is **Global**, or **Data Zone** for a deployment hosted on Azure. Ours is hosted on Anthropic, so we selected **Global**.
- **Deployment name** starts out as the model ID and is fixed once the deployment exists. We entered `my-claude-deployment`.

Foundry allows several deployments of one model under different names, which is the way to keep configurations or rate limits apart. Requests choose among them through the `model` parameter, so our code now passes `my-claude-deployment`.

*A side issue.* Lena could not follow Marek's notes because her **New Foundry** toggle was off. His paths, **Discover** > **Models** for the catalog and **Build** > **Models** for deployments, belong to the new layout. In the classic layout, models are deployed from **Model catalog**, and deployments with their endpoint details appear under **My assets** > **Models + endpoints**.